**`/deep-research` and research-style workflows**

`/deep-research` is a workflow bundled with Claude Code that fans out readers across changelogs, issues, and docs, then synthesizes what they found. It is a dynamic workflow, meaning a script that orchestrates many subagents. You are not limited to the bundled version, because a prompt can describe a narrower research job of the same shape:

```text
use a workflow to research how our three competitors handle rate limiting: read their public docs and recent changelog entries in parallel, then compare the approaches
```